An executive assistant complains that Claude pauses before accepting every meeting invitation, and asks IT whether an automatic check could decide instead.

That pause is the default in Claude Desktop's local Microsoft 365 connector. Claude asks before each call to `outlook_respond_to_event`, `outlook_delete_event`, `outlook_set_vacation`, or one of the eight send tools, such as `outlook_send_mail`. An administrator can set those tools to `allow` in the connector entry's `toolPolicy`, which lets Auto mode's safety classifier decide on Claude's calls in a task that runs in Auto mode. Tasks offer that mode only if `autoModeEnabled` is `true`.

The change reaches beyond the assistant. In tasks in Manual or Accept edits mode, and in every Chat conversation, Claude calls the allowed tool with no prompt and no classifier check, for every user who gets the entry.